The operations manager of a small patent firm is asked why one associate can pull litigation filings into Claude while another sees nothing. He needs to know which conditions have to be met before it works.

The tool in question is the Ex Parte connector for Claude, and its marketplace listing sets out three conditions. First, the connector is used with an Ex Parte Enterprise account. Second, MCP must be enabled for that account. Third, record permissions and document availability apply, so a working connection does not mean that every record or document can be opened. His checklist follows from this. He confirms that the associate is using an Enterprise account, checks whether MCP is enabled for it, and then looks at whether the associate has permission for the record and whether the document is available.